**`McpInput` in the TypeScript Agent SDK**

`McpInput` is the input type that the TypeScript Agent SDK assigns to tools supplied by MCP servers. These tools do not share one fixed tool name. Each gets a dynamic name built from the server and the tool, in the form `mcp__<server>__<tool>`, with double underscores between the parts. The type is a single index signature that maps string keys to `unknown` values:

```typescript
type McpInput = {
  [k: string]: unknown;
};
```